Some fields make sense only part of the time, such as a discount on an order. In a structured outputs model for the Claude PHP SDK (a class implementing `StructuredOutputModel`), declaring `public float $discount;` makes the field required, because every non-nullable property is. Writing `public ?float $discount;` makes it optional. What separates the two outcomes in the JSON schema is nullability, expressed with PHP 8's `?type` syntax.